**Sentry × Claude Managed Agents: the cookbooks version and the quickstarts version compared**

Anthropic's Sentry example for Claude Managed Agents, the hosted runtime for stateful, tool-using agents, has existed in two forms. The older one lived in anthropics/claude-cookbooks, and the current one is in anthropics/claude-quickstarts. People who set up the older form will find that the scheduled triage runs just as it did. The differences are limited to two areas: the way the vault, environment and agent are defined and created, and the way the model is selected.

| Area | Old version (claude-cookbooks) | Current version (claude-quickstarts) |
|---|---|---|
| Scheduled triage | Baseline behavior | Runs the same way |
| Setup and configuration | Included `setup_agent.py`, `update_agent.py` and `agent_config.py` | `agents/sentry-triage/*.yaml`, created with `./agents/setup.sh` and the `ant` CLI |
| Model selection | `COOKBOOK_MODEL` override | `model` in `agents/sentry-triage/agent.yaml` |

**Resource definitions.** In the quickstarts version, YAML files under `agents/sentry-triage/` hold the definitions of the vault, the environment and the agent. The shell script `./agents/setup.sh` and the `ant` command-line tool create them. All three Python files from the cookbooks version, `setup_agent.py`, `update_agent.py` and `agent_config.py`, are gone.

**Model.** `COOKBOOK_MODEL` did not survive the move. Someone who relied on that override now opens `agents/sentry-triage/agent.yaml` and sets `model` there, in the same file pattern that defines the example's other resources.